# Why an Asynchronous API Refuses Real-Time Options: The Logic of Message Batches

Several rules of Claude's Message Batches API follow from how it delivers work. A developer hands over many Messages requests at once, they are processed asynchronously, and the output is collected later. In exchange for giving up immediate responses, the developer pays 50 percent less and gets higher throughput. Options designed for a caller who is waiting on a live connection have little meaning in that arrangement.

Streaming is the plainest case. A batch returns its results as a single file, so there is no stream to deliver, and `stream: true` in a batched request produces a validation error.

Fast mode, set through the `speed` parameter, tunes synchronous latency. Asynchronous batch processing is not affected by that kind of tuning, so `speed` is rejected too. Server-side fallback, set through `fallbacks`, does not apply to batches either and meets the same validation error.

Timing also shapes prompt caching. A batch can take longer than 5 minutes to process, so when its requests share context, the 1-hour cache duration is worth considering for better cache hit rates. Cache pre-warming, which uses `max_tokens: 0`, is unsupported inside a batch: an ephemeral cache entry written during batch processing would likely expire before the follow-up request ran. Each batched request therefore needs `max_tokens` of at least `1`.

Prompt caching itself remains usable in batches. Only the pre-warming technique is excluded.